**Agent tool output and the resolved model**

The Agent tool's output in the Claude Agent SDK for TypeScript gained a piece of information in version 0.3.212: the resolved model. It is included when a mid-turn model swap changed the model that the subagent was using. An application reading the Agent tool's output can learn from it which model the subagent resolved to after such a swap.